**I've built a small internal tool with Claude Code. Has anyone made something like that available to colleagues through Claude Cowork?**

Jackie Vullinghs, a Partner at the venture capital firm Airtree, did this with a personal CRM, a system for tracking contacts and relationships. Vullinghs built the CRM with Claude Code and connected it to Claude Cowork through a custom MCP, which is a connection between Cowork and an outside system. With that link in place, other people on the Airtree team can query the CRM. Vullinghs mentioned it while explaining Airtree's finding that Cowork's value scales with the number of systems connected to it.